**I just created a repo, made one commit, and want to try `/ultrareview` in Claude Code. Will it have anything to look at? And what if I script it?**

Since Claude Code 2.1.277, a new repository's first commit is reviewed in full. That release also improved what happens when there is nothing to review: the messages tell you which case you are in and offer a command that reviews your latest commit.

Scripting has a stricter rule. In non-interactive sessions, 2.1.277 changed `/ultrareview` to refuse when the repository has no base branch or shared history, so check for those before running it that way.